**The `iResult` parameter in the Zoom plugin's status example**

`iResult` is the second parameter, an `int`, of the Zoom Meeting SDK callback `onMeetingStatusChanged(MeetingStatus status, int iResult)`. The Windows example in the partner-built Zoom plugin (`anthropics/knowledge-work-plugins`) labels it differently depending on the status. With `MEETING_STATUS_ENDED` it is logged as the reason, and with `MEETING_STATUS_FAILED` it is logged as the error.

```cpp
std::cout << "[MEETING] Status: ENDED (Reason: " << iResult << ")" << std::endl;
std::cout << "[MEETING] Status: FAILED (Error: " << iResult << ")" << std::endl;
```